Can a runaway script that calls the Claude API all weekend inflate a developer's Claude subscription bill? It cannot. When the Claude Console organization behind the script has no included credits and no purchased credits left, its requests stop and stay stopped until the next monthly API credits land. Organizations invoiced through Anthropic sales differ, since usage past the credits goes through their usual billing. In either case, API usage is not charged to the Claude Max, Ultra, or Team plan that supplies the monthly credits.